A script that only fetches plugin data from a Claude Enterprise organization makes `GET` calls, so its Enterprise Admin API key can do the job with `read:plugins`; two other scopes permit reads as well. Once the script starts changing things through the Plugins API with `POST` or `DELETE`, the scope those endpoints accept is `write:plugins`. One key may carry both plugin scopes, and certain endpoints additionally accept scopes beyond these two.